While researching a new backpack line, a product planner asks what young shoppers think about a feature, and it turns out the available research doesn't address it. He wonders whether that is the end of the road, and whether asking has set anything in motion. With the Cafeteria connector for Claude, a question that Cafeteria's data doesn't cover can lead to an offer for a custom research table. Seeing the offer and requesting the table are separate steps. The request goes to the Cafeteria team only if he asks for it. He can read the offer in Claude and leave it there, or he can say that he wants the table, in which case the connector sends that request to the Cafeteria team.